**If I log out of Claude in Word, my Outlook stuff is safe, isn't it? I'm not even in Outlook.**

Not necessarily. Logging out of the Claude Office add-in deletes Claude for Outlook data whether you do it in Outlook or in another Office app that shares Outlook's storage. What gets deleted is your saved Claude for Outlook conversations, your writing style, and what Claude has learned about how you write.

The deletion also isn't limited to your account. It covers every account that has used Claude on that device, which matters on a shared computer. The add-in asks you to confirm before it proceeds, and once you do, the deleted data can't be recovered.